**Q: For showing shares of a total, I assume the create-viz skill goes straight to a pie chart?**

A: It doesn't. For part-to-whole composition, meaning how individual pieces add up to a total, the create-viz skill in Anthropic's Data Analyst plugin recommends a stacked bar chart or an area chart. Pie charts are something it advises avoiding unless there are fewer than 6 categories. A breakdown with four categories therefore falls within the exception, while one with six or more does not. This guidance belongs to the chart-selection step, which applies when you haven't specified a chart type and Claude is asked to recommend one.